The Windmill HR connector for Claude lists four tools for 1:1 (one-on-one) meetings in Windmill, the performance review platform it connects to:

```
one-on-one-events_next
one-on-one-events_query
one-on-ones_calendar_query
one-on-ones_create
```

Its tool list in the Claude marketplace also includes three other names, two of which refer to a help center:

```
help_center_page_load
help_center_search
load_resources
```